**An empty reply during effort testing**

During an effort comparison on Claude Sonnet 5.6, a request might hit its `max_tokens` limit (`MaxTokens` in C# and Go, `maxTokens` in Java and PHP) and come back with no text at all. Another run might consume far more tokens while quality stays flat. Both outcomes are possible at one particular level out of the five that `output_config.effort` accepts, so evaluate the other four before it. That level is `max`.